Priya, a backend developer, is sketching the live connection between a chat window and a server for an email assistant. Her whiteboard has a dozen message kinds, and she wonders how few she needs for one-click buttons.

The email-agent demo in Anthropic's claude-agent-sdk-demos repository offers a compact model. Its Actions Specification (v2) describes actions, which are specific operations that a user triggers with one click, and it carries them over WebSocket with four message types.

Three travel from server to client:

- `action_templates` lists the available templates, the user-specific patterns that have handler functions.
- `action_instances` delivers templates that the agent has filled in with parameters.
- `action_result` reports how an execution ended.

Only one travels from client to server: `execute_action`, which asks the server to run an instance.